The delete confirmation for a conversation in Claude Desktop for Claude for Government tells you what happens to the designs and slide decks you made there with Design and Slides (beta), so read it first. If it mentions artifacts or is titled **Delete chat**, the designs and decks made in that conversation are deleted too. The exception, in Claude Desktop 20.3155.0 or later, is any design or deck that you also changed in another conversation. With any other confirmation, they stay on the **Artifacts** page.